Rampify, an SEO and AI search visibility plugin in the Claude marketplace, generates three kinds of page markup from within Claude: title tags, meta descriptions and JSON-LD schema. According to its listing, this output is validated against length and keyword rules. Rampify can also audit a page's content against the keywords that the page targets.